# The shape and size of an IP allowlist

An organization's IP allowlist is a set of address ranges that the Claude Admin API can read and replace (beta, header `admin-ip-allowlist-2026-10-22`). Rules about form and size govern what a write may contain.

Each range is normalized on the way in. The list holds `203.0.113.0/24` when you send `203.0.113.5/24`, holds `203.0.113.5/32` when you send `203.0.113.5`, and holds `2001:db8::/48` when you send `2001:DB8:0:0::/48`. If two entries describe the same network, the API answers 400 `ip_allowlist_duplicate_range` and names the network in `ip_range`. The version string `ip_ranges_version` is determined by the ranges only, so turning the allowlist on or off leaves it the same.

Breadth is capped for additions. The broadest IPv4 range you can add is `/8`, and the broadest IPv6 range is `/32`. Anything wider draws 400 `ip_allowlist_range_too_broad`, and the range in `ip_range` must be split into narrower ones.

Size is capped twice. Growing the list past 1,000 ranges returns 400 `ip_allowlist_too_many_ranges`. More than 450 ranges added plus removed in one request returns 400 `ip_allowlist_too_many_changes`. A range or list already over the limits is allowed to stay.

A change larger than 450 becomes a sequence: read the list, send up to 450 changes, and repeat from each response until the target is reached. Since every saved list is applied, your own address belongs in each, and new ranges go in before the ones they replace come out. A full list can't hold old and new ranges at once, so room comes first from deleting unused ranges or combining several into one.

One further 400 has nothing to do with the list's content. `organization_type_not_supported` means the organization's type isn't served, as when it has left Claude Enterprise.